A developer at a bike-share company uses one agent for several cities. For the Lisbon setup he needs standing background that holds for the whole session, without rewriting the agent's main system prompt.

A `system.message` event fits, in the `initial_events` of Create Deployment (`POST /v1/deployments`, Claude API beta Managed Agents). It adds text-only privileged context for the accompanying turn and all later turns. The content is appended as a `role: "system"` turn and does not replace the top-level system prompt.

```json
[
  {"type": "user.message", "content": [{"type": "text", "text": "Plan tonight's rebalancing."}]},
  {"type": "system.message", "content": [{"type": "text", "text": "This session covers Lisbon only."}]}
]
```

At most one is allowed per request. It must be the final event, immediately after the `user.message`, `user.tool_result` or `user.custom_tool_result` it accompanies. Only models that accept mid-conversation system messages support it.